The media stream in the Zoom Video SDK for Web, returned by `client.getMediaStream()` only after `client.join()` completes, carries the basic camera and microphone controls. As the Zoom plugin's video-sdk/web skill shows, video has two awaited methods, `startVideo()` and `stopVideo()`, and audio has four: `startAudio()`, `muteAudio()`, `unmuteAudio()` and `stopAudio()`.

```javascript
await stream.startVideo();
await stream.stopVideo();

await stream.startAudio();
await stream.muteAudio();
await stream.unmuteAudio();
await stream.stopAudio();
```